**My AWS account is linked in the Verification Portal. Can I skip requesting access in AWS?**

*I thought linking was the opt-in for Bedrock ZDR.*

Linking doesn't replace the request. When you offer zero data retention (ZDR) on Claude to your end customers (your own customers) through Amazon Bedrock, the path depends on whether the AWS account already has ZDR, which your Anthropic account team can tell you.

An account without ZDR starts with **Request access in AWS**, even if it's already linked in the Verification Portal.

An account that has ZDR needs no opt-in. Check which end customers are eligible, move all other traffic to an account without ZDR, and then continue with **Check the models and set the retention mode**.